**Q: Do I have to stash a tool's arguments in `PreToolUse` so I can pair them with the output afterwards? I'm on the Python Agent SDK.**

That bookkeeping isn't needed. The `PostToolUse` event in `claude-agent-sdk` is called after a tool call succeeds, and its input type, `PostToolUseHookInput`, includes both sides of the call. `tool_name` names the tool that was executed, `tool_input` holds the input parameters that were used, `tool_response` holds the response from the execution, and `tool_use_id` is the unique identifier for that tool use.

```python
def record_call(hook_input):
    return {
        "id": hook_input["tool_use_id"],
        "tool": hook_input["tool_name"],
        "input": hook_input["tool_input"],
        "response": hook_input["tool_response"],
    }
```

`tool_response` is typed `Any`, so check its shape before you treat it as a string or a dictionary.